An agency strategist is puzzled by a client. The client's team has more ideas and draft copy than it can use, yet campaigns still ship slowly, and buying another writing tool has not helped. She wants a sharper diagnosis.

Anish Chadalavada, co-founder of Gradial, an AI-native platform that executes enterprise marketing work, offered one in Anthropic's case study on the company: "Enterprise marketing teams don't have a creation problem. They have an execution problem. And existing software tools don't understand or integrate with the workflow context needed to solve it."

By his account, the bottleneck sits in the steps between brief and live campaign. The case study counts 20-plus of them, including authoring, QA, asset tagging and approval chains. Gradial's agent harness includes a knowledge graph that stores each customer's brand and workflow context.